**What does Claude for Manufacturing's root-cause-capa skill do with a thin NCR, say one with no requirement cited, or one with nothing measured?**

Those two gaps get different treatment. An NCR is the nonconformance report handed over by the `ncr-writeup` skill. If its cited requirement is missing, root-cause-capa blocks and points the user back to `ncr-writeup`. A subjective finding is handled another way. With no measured characteristic, the SPC (statistical process control) check cannot run, so the skill tells Claude to skip that check and explain why. Claude is not to substitute an impression of the process for the computed result.